A museum's software engineer wants a Windows program to join a video session and send a rendered 3D tour with recorded narration in place of a webcam and a real microphone. He needs to find where the program's own media objects are attached.

The Zoom Video SDK for Windows accepts them in `ZoomVideoSDKSessionContext`, the structure passed to `joinSession`. It has four pointers for custom media:

```cpp
IZoomVideoSDKVideoSource* externalVideoSource;
IZoomVideoSDKVirtualAudioMic* virtualAudioMic;
IZoomVideoSDKVirtualAudioSpeaker* virtualAudioSpeaker;
IZoomVideoSDKVideoSourcePreProcessor* preProcessor;
```

`externalVideoSource` takes a video source for injection, which suits the tour, and `virtualAudioMic` takes a virtual microphone for injection, which suits the narration. `virtualAudioSpeaker` takes a virtual audio speaker, and `preProcessor` takes an object for video preprocessing. The Windows API reference in the partner-built Zoom plugin, part of Anthropic's knowledge-work-plugins repository, documents these fields.